**Persistence and resume: two questions to ask**

Persistence and resume code can edit a Claude API conversation without any explicit rewrite. First, does replay rebuild messages from database or ORM objects instead of from the stored wire JSON, the messages as actually sent? Second, does a restart, a resume, a deploy or a new template version re-render the system prompt or the opening message? Either can change content that `thinking` signatures recorded on preserved thinking models such as Claude Fable 5.1 and Sonnet 5.5+.